**Q: Listing Claude user profiles on Google Cloud, Anthropic managed: which URL and which token?**

On Google Cloud (Anthropic managed), the beta List User Profiles endpoint keeps its `/v1/user_profiles` path, placed at the end of a `claude.googleapis.com` URL that includes your project. The bearer token comes from the `gcloud` command-line tool:

```bash
curl https://claude.googleapis.com/v1/projects/$ANTHROPIC_GOOGLE_CLOUD_PROJECT/locations/global/claudeOrganization/invoke/v1/user_profiles \
    -H 'anthropic-version: 2026-10-21' \
    -H "Authorization: Bearer $(gcloud auth application-default print-access-token)"
```

Set `ANTHROPIC_GOOGLE_CLOUD_PROJECT` before running it. The location segment of the URL is `global`. The `gcloud auth application-default print-access-token` command runs inline and its output fills the `Authorization` header, so this request doesn't use `ANTHROPIC_API_KEY`.